**Test plan: verifying a directory sync before it writes to a Claude Console organization**

*System under test:* a script that reads people and roles from an identity provider and applies them through the Claude Admin API. Its membership writes are sensitive actions, which by default require an access token with the `org:admin` scope.

**Case 1: each change maps to the right request.** Feed the script one sample record per row and compare the request that it plans. All paths are under `https://api.anthropic.com/v1/organizations`.

- New person: `POST /invites`
- New organization role: `POST /users/{user_id}`
- Departure: `DELETE /users/{user_id}`
- Joins a workspace: `POST /workspaces/{workspace_id}/members`
- New workspace role: `POST /workspaces/{workspace_id}/members/{user_id}`
- Leaves a workspace: `DELETE /workspaces/{workspace_id}/members/{user_id}`

Fail the case if a role change comes out as `DELETE`, since that method removes the member.

**Case 2: an admin is absent from the directory.** Record what the script plans. If its credential can manage admins, a sync script can remove that admin, so a person should confirm that the planned behavior is intended.

**Case 3: the directory lists an admin with a different role.** Inspect this separately, because a script whose credential can manage admins can also take away the admin role without removing the member.

**Case 4: the change targets the only admin.** The Admin API refuses any request that would leave the organization without an admin. It answers with a 400 whose `error.details.error_code` is `cannot_remove_last_rbac_role`. The script should report that someone else must be made an admin first.

That refusal concerns the final admin only, so it doesn't replace cases 2 and 3 for an organization with several admins.